Rosa, an operations manager, has a plugin file that a developer on her team put together. She goes to send it in a claude.ai chat, and the app stops to ask her a question first, saying that the file may contain a secret key.

The prompt comes from a change listed in the Claude Code 2.1.323 release (November 12, 2026). It changed claude.ai chats and Cowork tasks to check a plugin file for secret keys before sending it, and to ask first if the file may hold one.

The question arrives before the file is sent, so Rosa has time to act. She holds off, asks the developer whether a key was left inside, and sends a cleaned copy afterward. The prompt appears when a file may hold a key, so it signals a possibility to check. She would meet the same check in a Cowork task.